Translating a document, extracting data from invoices and receipts, transforming media, and investigating and fixing a bug are all one-off tasks. A Claude Agent SDK deployment can serve such work by starting a fresh container for each user task, letting the user interact with the AI until the task finishes, and then destroying the container. This approach is called the ephemeral session pattern.